Shared client code can send the same fast mode request shape to Claude Opus 5 and to Claude Fable 5.2 on the Claude API. Claude Fable 5.2 honors `speed: "fast"` in Messages API requests with or without the beta header, while Claude Opus 5, whose fast mode is a research preview, needs it. Code serving only `claude-fable-5-2` may remove `fast-mode-2026-02-01`, and code still calling `claude-opus-5` in fast mode has to keep it.